**`inference_data_privacy` on `anthropic_beta_workspace`**

`inference_data_privacy` is a read-only attribute of the `anthropic_beta_workspace` data source in the Anthropic Terraform provider. It describes where a Workspace's retained inference data and transcript copies go and whether Anthropic's human review applies. Three attributes are nested in it: `human_review`, `safeguards_storage` and `transcripts_storage`. Terraform reads it only if `efs-2026-10-01` is put in `betas`, the list of values sent in the `anthropic-beta` header.

```hcl
data "anthropic_beta_workspace" "example" {
  workspace_id = var.workspace_id
  betas        = ["efs-2026-10-01"]
}
```